**Q: How do I get Claude to review my pull request again?**

Post this as a comment on the pull request:

```text
@claude review
```

Make it a top-level pull request comment, meaning a comment on the pull request itself. That requests a new review from Code Review, the managed service that a Claude organization turns on for a set of GitHub repositories, so it applies to pull requests in those repositories. Claude posts the findings from a review as inline comments, a summary in the review body, and a check run named **Claude Code Review**.